# Self-check quiz: the Compliance API Security posture comparison

The questions concern the daily check of stored Activity Feed attestation activities against current results from the Claude Compliance API Security posture endpoint.

**1. A dashboard shows only today's results. Must it run the check?**
No. The once-a-day comparison exists to find what a SIEM (security information and event management) store lacks and to pick out mismatches that need a person. An integration limited to current results can skip it.

**2. A Compliance Access Key holds only `read:compliance_org_data`. Is that enough?**
No. That scope reads the endpoint, and the feed needs `read:compliance_activities` too. `read:org_audit` covers both. The key must also cover the organization.

**3. The newest activity is `lapsed` with `accepted_risk`, yet the response still shows an attestation. Mismatch?**
It is a Match if the attestation has the earlier activity's time and `state` is `check_passing` or `setting_changed`. A `null` `attestation` matches as well. For `lapsed` with `completed` or `control_failed`, only `null` matches.

**4. The newest activity is `cleared`, or none is stored, and `attestation` is `null`. Always a Match?**
Yes, except when `status` is `failed` and `current_value` is `null`. With no newest activity whose value is `control_failed`, that combination is a Look into: the store is missing an attestation as Failed. Follow the placeholder rules (a placeholder is a stand-in for what one source lacks, kept apart from stored activities) and act once when `status` leaves `failed`.

**5. The store holds an `attested` activity with `control_failed`, and `attestation` is `null`. Which statuses are Expected?**
Three kinds: `failed`; any status the automatic check gives; or `not_attested` from the end date (`review_date`, in UTC) onward. There is nothing to compare, but act once when `status` leaves `failed` from that date on.